**Controlling what the test client says it supports**

Rafael's MCP server behaves differently depending on what a client announces: which project folder it exposes, which extensions it supports, and whether it accepts elicitation. He wants to try several combinations without writing his own client.

An MCP Inspector catalog entry has three fields for what gets advertised to the server. `roots` lists the roots advertised through the `roots` capability, each as `{ "uri", "name" }`. `advertisedExtensions` holds per-extension overrides of which extensions the Inspector advertises, keyed by extension id. `elicitCapability` sets the elicitation capability to `off`, `url`, `form` or `both`, defaulting to `both`.

```json
{
  "command": "node",
  "args": ["build/index.js"],
  "roots": [{ "uri": "file:///Users/me/project", "name": "project" }],
  "elicitCapability": "form"
}
```

Only `mcpdo` reads `elicitCapability`. It is the experimental connection client, installed as a separate bin and not reached through the `mcp-inspector` launcher.